**Stopping an unattended run from waiting out a distant usage limit**

Dmitri runs Claude Code overnight to migrate a legacy codebase, with nobody watching. He uses unattended retry mode, controlled by `CLAUDE_CODE_RETRY_WATCHDOG`. One morning he finds the job still waiting, because it hit a usage limit whose reset was a long way off. He would rather have the request end.

Claude Code 2.1.301 added an environment variable for this case:

```
CLAUDE_CODE_RETRY_WATCHDOG_MAX_USAGE_LIMIT_WAIT_MS
```

With it, unattended retry mode ends a request at a usage limit that resets too far away instead of waiting. Dmitri sets it in the environment of his overnight job, alongside `CLAUDE_CODE_RETRY_WATCHDOG`. The variable concerns unattended retry mode and usage limits specifically: when the reset is too distant, the request finishes rather than holding the job open.